A coverage banker has a breakfast with a chief financial officer tomorrow. He wants a short profile of the company, a rundown of recent deals in its industry and a sense of what to expect on its next results call, all drawn from Capital IQ Pro, the platform his team relies on.

The S&P Global plugin, built by S&P Global as an Anthropic partner, brings Capital IQ Pro into Claude's context. Its skills include company tear sheets, industry transaction summaries and earnings call previews, which cover his three requests. Anthropic's explanation for partner-built plugins is that finance professionals rely on proprietary data and specialized platforms that no general-purpose plugin can replicate. The S&P Global plugin is in Anthropic's public finance plugin repository, the same place as Anthropic's own five finance plugins for Cowork.